Every afternoon, sessions queue up on Diego's small fleet while the slots sit occupied by colleagues who left for meetings. He wants the Claude Code self-hosted runner, the process that executes cloud sessions on his hosts, to free those slots by itself.

`--release-idle-session-min <n>` releases a session slot after N minutes of inactivity, once a turn finishes or the session is waiting for the user's action. Its default, `0`, disables it. Some sessions don't count as idle, so Diego pairs it with `--kill-session-after-min`, a wall-clock limit:

```bash
--release-idle-session-min 30 --kill-session-after-min 480
```

The variable `SELF_HOSTED_RUNNER_SESSION_IDLE_MS` takes milliseconds, so 30 minutes is `1800000`. A finished background task keeps a session busy for at most the `SELF_HOSTED_RUNNER_BG_RESULT_GRACE_MS` window. To delay a release, he can set `--hold-idle-file` (v2.1.311 or later). Self-hosted environments are a public beta for Team and Enterprise plans.